The connection check in Claude Tag's Federated agent access is offered in the console when you connect a gateway. It confirms that the gateway rejects a token whose subject isn't your organization. AWS role, Google Cloud identity, and authorization server connections have no connection check. Anthropic doesn't review your gateway, trust policy, or authorization server, so you verify the rest yourself with the steps on each setup page.